Sofia's scheduling assistant inserts the current time into its system prompt before each call to the Claude API. She enabled reuse of that prompt, yet every response reports fresh `cache_creation_input_tokens`, the count of tokens written to the cache, and the prompt is never read back.

The timestamp explains it. The Claude API's prompt cache, which stores repeated content for later requests, is extremely sensitive to changes. Altering even one character in the system prompt invalidates the whole cache for the system prompt, and the same holds for the tools: a single edited character in a tool definition invalidates the entire cache for that component.

Since prompt caching helps only with identical content, Sofia needs her cached system prompt to stay the same character for character. She removes the changing time from it, and follow-up responses then show `cache_read_input_tokens`.